**Q: I assumed user profiles were purely an EFS thing. We serve Claude through Amazon Bedrock, and a new client isn't using Enterprise Frontier Safeguards, so I can skip the profile, right?**

No, you still create one. A user profile identifies an end customer (a company you serve Claude to) to Anthropic, and an end customer who doesn't use Enterprise Frontier Safeguards (EFS) gets one too. The difference is in how you make it: for a non-EFS end customer, create the user profile without the attestation.

What you can skip is the Bedrock project. Projects isolate end customers who use EFS, so this client doesn't need one. Once the profile exists, send its ID as `user_profile_id` on the client's requests, with no project ID alongside it.